Additional configuration for an LLM gateway in Claude Code means the variables that some gateways need on top of the base URL and credential. The gateway is a proxy your organization runs in front of the model provider. Examples include a custom header, a credential helper, model discovery, a provider-format base URL, and turning off traffic outside the gateway path. Set them only if your administrator named them or your network restricts egress.